# Questions and answers: exit codes of `claude plugin eval`

`claude plugin eval` is the Claude Code command that scores a plugin against test cases. CI jobs act on its exit code.

**What does exit 0 promise?** Every case scored at or above `--threshold`, and nothing else failed the run.

**Does exit 1 always mean a low score?** No. It means the suite failed, and a case under the threshold is only one cause. Others include a case file that failed to load, a run that failed to start or ended on an API error, no cases found, no way to ask you to trust the plugin directory, an invalid option, and a failed `--json` write.

**Why did I get exit 2?** The run was partial. Either your credential was rejected before or at the first run, or the `--max-cost-usd` ceiling was hit. The JSON result is still written, carrying `partial: true` and the reason.

**How can spend exceed `--max-cost-usd`?** The ceiling, which is unset by default, is tested before each run begins, and started runs are allowed to finish. It applies to the list-price cost estimate rather than plan usage.

**What are 130 and 143?** 130 means the command was interrupted, and partial results are written. 143 means it was terminated, for instance by a CI timeout.

**The plugin scored worse than the no-plugin baseline. Does the build fail?** Not for that reason. The with-minus-without delta never affects the exit code, nor do problems writing or publishing the HTML report.

**Should partial results go into a score trend?** Leave out `partial: true` documents and runs with `skippedPaidGraders`. To keep costs predictable, use `--ablation none` where you don't need the delta, and give quick every-change suites only graders that call no judge.